An incident manager at a shipping company has just closed a review of an outage involving Model Context Protocol (MCP) servers. She believes the cause points to something missing in the protocol, and she wants the story to count without exposing her company's details.

The MCP Enterprise Interest Group collects this kind of material under problem statements and use cases. It documents enterprise pain points and production failure scenarios, with the failure scenarios anonymized. The purpose is to build an evidence base for prioritizing specification work.

Her review can be reshaped into an anonymized scenario: what the deployment looked like, what failed, and which requirement MCP did not cover. The Enterprise Interest Group does not write the fix, because concrete specification changes are driven through the appropriate Working Groups.